$20 per month with the annual discount, or $25 per month when billed monthly: these were the two rates Anthropic set on January 28, 2026 for standard seats on the Claude Team plan. The gap between the two billing options was $5 per seat each month. Anthropic published the figures when it lowered Team plan prices to make the plan more accessible for growing teams.